A full disk at the moment you fork a Claude Code session can break a later rewind. Forking carries the original session's backups over by copying them, and any backup that Claude Code can't copy never reaches the fork. If you then use `/rewind` in the fork and pick a checkpoint that needs the absent backup, the restore may stop with the error `No files were restored`. This applies to forks made, for example, with the `/branch` command or the `--fork-session` flag.